A quality engineer finds production and downtime files in the plant's export folder but nothing from the inspection system, and he has no idea what to ask IT for. The Claude for Manufacturing plugin's `onboarding` skill covers the case. When the exports do not exist yet, or when any one expected source is missing from the folder, Claude is told to write an export request specification for that source in the same run rather than only listing it among the gaps. A missing historian or quality export gets its specification just as an empty folder does. The specification states the exact fields with types and units, the format, naming, landing path, cadence, window and late-record handling. Details are in `reference/interview.md`.